# How to sequence Zoom Probe SDK calls from permission to cleanup

The Probe SDK 5-Minute Preflight Runbook, part of the partner-built Zoom plugin in Anthropic's knowledge-work-plugins repository, gives a five-stage lifecycle order for Zoom Probe SDK web diagnostics. Compare your integration against it:

```text
1. requestMediaDevicePermission()
2. requestMediaDevices()
3. diagnoseAudio(...) / diagnoseVideo(...)
4. startToDiagnose(jsUrl, wasmUrl, config, statsListener)
5. stopToDiagnose* and cleanup() on exit
```

**Before you begin.** According to the runbook, you don't need Zoom Marketplace credentials for core diagnostics. You do need device IDs for explicit audio input/output and camera diagnostics.

**Stages 1 to 3.** Call `requestMediaDevicePermission()` first and `requestMediaDevices()` after it. The audio and video calls, `diagnoseAudio(...)` and `diagnoseVideo(...)`, follow those two. Keep the stream lifecycle explicit by using `releaseMediaStream`.

**Stage 4.** Call `startToDiagnose` with its four arguments: `jsUrl`, `wasmUrl`, `config` and `statsListener`. The runbook advises keeping the stats callback lightweight and avoiding work in it that blocks the UI thread.

**Stage 5.** On exit, call `stopToDiagnose*` and `cleanup()`. Two timing rules from the runbook apply here:

- Persist a snapshot of the final report before cleanup.
- Always stop active diagnostics before the page unloads or the user navigates away.

The second rule is worded with "always", so check every path by which the page can be unloaded or left while a diagnostic is still active.